A developer moving a script from hand-written HTTP calls to Anthropic's tooling can drop one chore. The raw version had to include this header on each Claude Managed Agents request, absent other header instructions for the feature in use:

```http
anthropic-beta: managed-agents-2026-04-01
```

After the move, no such line needs to be written, because the beta header is set for you by the SDK and by the `ant` CLI.